**Reference: places where the `thread` parameter gets rejected**

The `thread` parameter belongs to message threads, a beta (header `message-threads-2026-08-12`) that lets a `/v1/messages` request continue a stored conversation by sending only new messages. Code that reuses one request object for several purposes can carry `thread` somewhere that doesn't accept it. Three such cases follow.

| Where `thread` appears | Result |
| --- | --- |
| A token counting request | 400 error |
| A Message Batches request item | The item ends with `invalid_request_error` in the batch results |
| A request that uses compaction on demand | 400 error |

*Token counting.* Drop `thread` and count the full conversation, together with `system` and `tools`.

*Message Batches.* Batches don't support threads, so build batch items without `thread`. The failure shows up in the results for that item.

*Compaction on demand.* The 400 is triggered by setting the `compaction` parameter or by sending a `compaction` block that has a `signature`. Only compaction on demand adds a `signature`. The feature's beta header, `compact-2026-09-04`, is still allowed on a thread, so a client that sends it doesn't have to strip it.

**Reading the rejection.** The API refuses most unsupported thread requests with status 400 and the code `thread_unsupported_request`. That covers most cases, not all of them. When `error.details.unsupported` is present, it is an array that names the cause, for example `["cache_control"]`. A request that breaks more than one condition gets an error that names just one, so a second cause can surface after the first is fixed. The remedy is to remove the named feature, or to send the full conversation without `thread`.